**Team conventions for Claude Managed Agents definitions (Python SDK, `beta` namespace)**

**1. Files first.** Agent and environment definitions are kept under version control and synced with the CLI command `ant apply`. Creating and updating resources is the control plane, and the CLI owns it. Python code owns the data plane: it starts sessions with a stored agent ID. Calls to `client.beta.agents.create` or `client.beta.environments.create` are accepted where a resource must be provisioned programmatically.

**2. State the networking flags.** A cloud environment's `config` contains a `networking` object. Ours use `"type": "limited"` and spell out two booleans, `allow_package_managers` and `allow_mcp_servers`. As a Python dict:

```python
config = {
    "type": "cloud",
    "networking": {"type": "limited", "allow_package_managers": True, "allow_mcp_servers": True},
}
```

**3. Web tools start off.** `web_fetch` and `web_search`, two tools in the built-in agent toolset, get `enabled` set to true only if the job description itself calls for the web. "It might be useful someday" does not qualify: general-purpose and open-ended agents leave both disabled, and the author tells the user how to enable them.

```python
tools = [
    {
        "type": "agent_toolset_20260401",
        "default_config": {"enabled": True, "permission_policy": {"type": "auto"}},
        "configs": [
            {"name": "web_fetch", "enabled": False},
            {"name": "web_search", "enabled": False},
        ],
    },
]
```

**4. Every paused call needs a real decision.** With `"permission_policy": {"type": "auto"}`, a tool call may halt pending approval, and the code that streams the session's events is where the answer is given. Two rules govern that code. When no human is observing the run, it responds `deny`. It never responds `allow` to all paused calls indiscriminately.